A researcher clones a set of open rubrics, points a scoring model at some generated math lessons, and wonders whether she can trust the scores on criteria about learning progressions and known student misconceptions.

The skills in Anthropic's k12-teacher-skills repository depend on Learning Commons' Knowledge Graph (KG), which the evals README describes as a curated, structured dataset of academic standards, learning progressions, misconceptions and high-quality instructional materials. That dependency reaches the rubrics. Criteria that reference specific KG-sourced content, such as standard progressions, IM misconceptions and learning components, require KG access to score accurately against real model outputs.

Before relying on those scores, she needs access to the KG. The README directs readers to https://learningcommons.org to get set up with the Learning Commons MCP.